Websites and WordPress, Domains & DNS, Email and Email Marketing, Ecommerce, Subscriptions & Payments, and VPS are the Hostinger services that Claude Code users can reach through a single marketplace plugin. That plugin is Hostinger Connector. A user who wants Claude to handle a storefront, a mailbox, a subscription or a virtual private server on Hostinger relies on the same plugin used for website deployments.